**Timeline: from SIGTERM to exit in a uvicorn-hosted agent worker**

This walk-through follows a Python webhook handler for a Claude Managed Agents self-hosted worker (beta), served by FastAPI on uvicorn. A work item, meaning a claimed session whose tool calls run on your host, is still in progress.

**Earlier.** A `session.status_run_started` delivery started `run_queued_work()`, the coroutine that drains the work queue, as a tracked task:

```python
task = asyncio.create_task(run_queued_work())
inflight.add(task)
task.add_done_callback(inflight.discard)
try:
    await asyncio.shield(task)
except asyncio.CancelledError:
    return {"status": "shutting down"}, 503
return {"status": "ok"}, 200
```

The shield means that a delivery which drops or times out leaves the task alive. Canceling it is the job of `shutdown()`.

**SIGTERM arrives.** uvicorn first lets open requests complete. Set `--timeout-graceful-shutdown` so that this wait has a limit. If the queued work ends during the wait, the handler answers 200 `{"status": "ok"}`.

**The shutdown hook runs.** In a FastAPI (ASGI) lifespan, that hook is the code following `yield`. Await this function there:

```python
async def shutdown() -> None:
    for task in inflight:
        task.cancel()
    await asyncio.gather(*inflight, return_exceptions=True)
```

**The item cleans up.** Because it is canceled and then awaited, the running item can upload memory files that changed and remove its store directories while the process still exists. A handler whose wait ends in `CancelledError` returns 503 `{"status": "shutting down"}`.

**Exit.** The handler's other two replies never involve a task: 401 `{"error": "signature verification failed"}` for a bad signature, and 200 `{"status": "ignored"}` for any other event type.